Half of Marta's mobile team writes code in editors they have used for years and has no wish to switch tools. She would still like AI help with the reviews and fixes that come after someone submits a change, and she wonders whether that forces everyone onto Anthropic's coding tool.

It doesn't. Anthropic has two products here, and they cover different stages. Claude Code helps a developer write code. Claude Ship starts working after the pull request opens, and it works in the repos where it has been turned on. Using Claude Ship does not require using Claude Code.

For Marta, this means the developers can keep writing code however they do now. Claude Ship, which is in beta, gets turned on for the repos she wants covered and picks up from the point where a pull request exists.